**Automatically approve (Claude Cowork)**

**Automatically approve**, labeled **Auto** on the picker, is the Claude Cowork approval mode in which Claude runs on its own and pauses to ask if anything looks unsafe. Its effect extends to your connectors as well. Accounts with separate **Chat** and **Cowork** options select it from the picker below the message box. On Team and Enterprise plans it appears unless it's off for the organization, and it is grayed out when the selected model can't be used with it.